The debug log in Claude Code records what happens to mods during a session. It gets a line for every module Claude Code loads or refuses, for every hook that fails, and for every result Claude Code refuses. A failing module or hook is skipped and the session carries on, so a broken mod can seem to do nothing. When the transcript offers no clue, this log is the place to look.